Writing "strong performance" does not count as explaining a quarter's results; the actual drivers have to be given. An earnings update also has to put a number on the beat or miss, display prior and new estimates together, state whether the price target moved or was kept, justify a confirmed or changed rating, assess the thesis impact, and analyze guidance where management gave it. These are the content checks in Step 15 of the earnings-analysis skill in Anthropic's anthropics/financial-services repository.